**My coworker swears Claude sent her an error when she mentioned it in our cross-workspace Slack channel, but I scrolled through and there's nothing there. Is she imagining it?**

She probably got a notice that only she can see. In a channel shared across workspaces in an Enterprise Grid, Claude Tag checks which workspaces the sender belongs to before it acts on a request. When it can't confirm that the sender's workspace belongs to the Claude organization the conversation uses, it shows the sender alone this notice:

> Claude can't work with you in this conversation: it couldn't confirm that your Slack workspace belongs to the Claude organization this conversation uses. If your workspace should have access, ask its admin to check which Claude organization it is connected to.